**Q: Beginner here. What do MCP servers actually add to an agent in Claude Managed Agents? And do I link my stored credential to one by the `name` I gave it?**

An MCP (Model Context Protocol) server exposes standardized third-party capabilities, so your agent can work with services such as Asana, GitHub or Linear.

The `name` is not what links the credential. That field is how an `mcp_toolset` entry refers to the server through `mcp_server_name`. Credentials are paired by URL: each credential in a vault (the store that holds your OAuth credentials) is tied to one MCP server URL, and Anthropic matches credentials to servers on that URL. For a server declared at `https://mcp.linear.app/mcp`, the vault credential has to be tied to that URL, whatever name you chose for the server.